**Q: We've built internal agents before and the feedback always dries up. How does Warp get people to keep giving it?**

A: The Warp team's advice is to make feedback effortless to give. That means capturing it where people already work, such as comments left directly on a pull request or an issue, and collecting it automatically with no extra submission step. Warp depends on this feedback because its agents improve through a loop in which human responses become edits to a skill, the file that holds an agent's instructions. Founder Zach Lloyd says, "Low friction is what keeps signal flowing." He adds: "If you make it too hard you're not going to get the feedback and you're not going to be able to improve the skill."